**`meetingCreate`, `meetings` and `listUpcomingMeeting`**

`meetingCreate` is the operation ID for creating a meeting in the Zoom Meetings API, and its path sits under a user. So do the two listing operations, `meetings` and `listUpcomingMeeting`, which list meetings and upcoming meetings respectively. The Zoom plugin's endpoint inventory in anthropics/knowledge-work-plugins records them under the Meetings tag, with `{userId}` identifying the user.

```
POST /users/{userId}/meetings            meetingCreate
GET  /users/{userId}/meetings            meetings
GET  /users/{userId}/upcoming_meetings   listUpcomingMeeting
```